**My teammate and I have identical workspace roles on Claude Platform, yet she can create an organization-scoped key and I can't. Bug?**

Probably not. Compare your organization roles instead of your workspace roles. On Claude Platform, three kinds of keys are governed by a member's organization role: service account keys, keys for the default workspace, and keys scoped to the organization (keys that pick a workspace on each request through a workspace ID header). Two people with matching workspace roles can therefore differ on these.

Workspace roles cover a narrower set. Workspace Limited Developer, Workspace Developer, and Workspace Admin let a member create personal keys and legacy workspace keys in that workspace, with the Claude Code workspace as an exception.